**Compose rollback says `no encryption key is configured`. Do I just copy the key over?**

*This is self-hosted Claude Managed Agents. I added a key during the upgrade.*

Copying is only the first step. The old release needs that key, but a server with a key can't use unencrypted secrets, so any leftovers must be encrypted too.

1. Copy the `CMA_STORE__CREDENTIALS_ENCRYPTION_KEY` line from the new `.env` into the old `.env`.
2. Run `docker compose down` in the old Compose directory.
3. From the new Compose directory, start the server and encrypt the secrets:

   ```bash
   docker compose up --build -d cma-server
   docker compose exec cma-server sh -ec '
     case "$(uname -m)" in x86_64) plat=linux_amd64 ;; aarch64) plat=linux_arm64 ;; esac
     exec "/opt/cma-server/bin/$plat/cma-server" reseal -config /etc/cma-server/config.yaml'
   ```
4. Redeploy the old release.